**Q: What does one Claude for M365 turn look like as a trace? I figured tool calls always nest under the model call.**

Not always. Each user turn produces up to six OpenTelemetry span types for your collector: `agent.query`, `agent.stream`, `agent.compaction`, `agent.tool_execution`, `agent.subagent_stream`, and `file.upload`.

`agent.query` is the root, with `agent.stream` and `agent.compaction` as its children. `agent.tool_execution` is a child of `agent.stream`, or of `agent.query` when the tool starts after its model call has ended. A PowerPoint slide worker's tool call is another exception: it is a child of the `agent.tool_execution` span of its `delegate_slides` call. `file.upload` sits outside the tree as a separate root span.